**Why a connector's display name can be missing or repeated**

Two rows of Claude Enterprise connector analytics can share one display name, and a single connector's claude.ai activity can land on its own row under a readable `connector_name`. A row can also have no display name at all. That happens when its `connector_name` needs no translation, when its id matches none of the organization's connectors, or when the organization does not have display-name resolution enabled. The field behaving this way is `connector_display_name`, returned by the Claude API's `GET /v1/organizations/analytics/connectors` endpoint to API keys with the `read:analytics` scope.